**I edited a spec on my laptop after uploading it to my Claude Code project, and the threads are still quoting the old text. Shouldn't it sync automatically?**

Uploads don't sync. In Claude Code Projects (public beta), a file you upload is a copy, so a change you make on your computer afterward never reaches the project on its own. Threads, the sessions Claude starts for each task, keep reading the version you uploaded.

To update it, upload the file again in the project's **Context** tab. When you're asked about the existing name, choose **Replace**. Repeat this each time you edit the local file and want the project to have the new version.